To keep one matter's records together, the matter-workspace skill in Anthropic's ip-legal plugin (claude-for-legal repository) gives every matter a folder with a summary of parties, type, key facts and overrides, a dated log, free-form notes and, optionally, a place for skill outputs. These correspond to the entries below, beside the practice profile:

```
~/.claude/plugins/config/claude-for-legal/ip-legal/
├── CLAUDE.md                       # practice-level practice profile
└── matters/
    ├── <slug>/
    │   ├── matter.md               # client, counterparty, matter type, key facts, overrides
    │   ├── history.md              # dated log of events, decisions, drafts, reviews
    │   ├── notes.md                # free-form working notes
    │   └── outputs/                # skill outputs for this matter (optional subfolder)
```